After a long afternoon of debugging, a game programmer wants to condense only a part of her conversation with the assistant, not the whole thing. She also remembers starting the conversation with a particular agent selected, and she would like not to name it again when she picks the work up tomorrow.

Claude Code 2.1.32 addressed both wishes. It added an option named "Summarize from here" to the message selector, and that option allows partial conversation summarization, so she can summarize a portion of the conversation.

The release also updated the `--resume` flag, which continues an earlier session. Since 2.1.32, `--resume` by default reuses the `--agent` value that was specified in the previous conversation. When she resumes tomorrow, the agent she chose today carries over without her passing `--agent` again.